Using AI as a partner in learning and as a tool for planning a career are the middle topics of one Claude Academy course. A framework called the 4D Framework comes before them, and a discussion of being "the human in the loop" comes last. This sequence is the structure of the course AI Fluency for Students.